`zero_fill_days`, `rolling_mean` and `log_floor` are three small data helpers in chartkit, the kit that comes with the graphing skill in Anthropic's claude-tag-data-viz plugin:

```python
zero_fill_days(pairs)
rolling_mean(values, w)
log_floor(values)
```

The first fills missing calendar days with zero, the second computes a trailing rolling average, and the third gives a lower bound one decade down for a log scale. None of them is a required step. The skill tells Claude to use them only when they fit.